Picture a weather lookup tool connected to Claude through hand-written application code. Claude calls the tool, so the code parses the `tool_use` block. The lookup produces an answer, so the code formats a `tool_result` response. On another occasion the lookup fails, and the code deals with that error using `is_error`. These three pieces of work together are what Claude Platform's tool use calls handling tool calls.